# The AI Fluency collection in Claude Academy: where to begin

Claude Academy groups its material on working well with AI into a collection called AI Fluency. The collection has three aims: to show what AI is good at, to show where it breaks down, and to teach how to work with it effectively. Three items are marked as starting points, and each approaches the subject from a different side.

**The practice of collaboration.** "AI Fluency: Framework and foundations" is about how a person works with AI. It sets four standards for that collaboration, which should be effective, efficient, ethical, and safe. Its organizing idea is the 4D framework, named for four terms that begin with the letter D:

1. Delegation
2. Description
3. Discernment
4. Diligence

**The technology itself.** "AI capabilities and limitations" turns from the person to the model. Its goal is an accurate mental model of what large language models can and cannot do. The topics it covers are next-token prediction, knowledge, working memory, steerability, and context limits.

**The team.** "Building effective human-agent teams" widens the view from one user to a group. It describes the change as a move from single-player AI to multiplayer AI, explores the benefits of that move, and teaches how to prepare a team for it. This item is in beta.

A learner who wants a method for everyday collaboration is served by the 4D framework item, one who wants to understand the abilities and limits of language models is served by the capabilities item, and one who is readying colleagues to work alongside agents is served by the beta item on teams.